# Test plan: a tool loop before it ships on Claude Opus 5.6

Each case covers a Messages API request that succeeds on Claude Opus 5.6 but can still trip the application around it.

**Case 1: the reply has no text.** Give the model a tool that messages the user, let it answer through that tool, and return the tool result. Claude Opus 5.6 might then respond with no `text` block. The loop passes if it checks that the block exists before reading it.

**Case 2: escaped tool arguments.** This case matters when migrating from Claude Opus 4.5 or 4.1. Claude Opus 5.6 might escape forward slashes or Unicode characters differently, so a tool call's `input` (csharp, go: `Input`) must go through a standard JSON parser. In Python, both spellings below parse to one value:

```python
import json

assert json.loads('"docs\\/a.md"') == json.loads('"docs/a.md"')
```

**Case 3: newlines at the edges.** Compared with Claude Opus 4.1, string parameters retain leading and trailing newlines. Feed such strings to every tool that matches text exactly and inspect the outcome.

**Case 4: a note after tool results.** Place a system message carrying a decision or handoff note directly after tool results. Claude Opus 5.6 might ignore that text. The message should open with a line that introduces what follows.

**Case 5: a long stretch of reasoning.** A thinking summary from Claude Opus 5.6 arrives only once the reasoning has ended. With LiteLLM, or any client that waits for text, raise the timeout and confirm that a hard prompt completes. If the interface streams summaries, confirm that it signals progress another way or uses thinking titles, which are in beta.